**Integration tools in the JupiterOne connector for Claude**

The JupiterOne connector lets Claude users review integration ingestion status, according to its Claude marketplace listing. Five of its tools concern integrations:

- `get-integration-definitions`
- `get-integration-instances`
- `get-integration-events`
- `get-integration-job`
- `get-integration-jobs`

Each name begins with `get-integration-`, and the singular `get-integration-job` and plural `get-integration-jobs` are listed as separate tools.